Prospecting, writing messages that sound like the sender, and recording each contact in the CRM can be a single request in Claude. The Small Business plugin, which needs a Pro, Max, Ultra, Team or Enterprise plan, covers those jobs with the lead-finder, outreach-composer and crm-autopilot skills. The one command that runs all three is /grow-pipeline, which can be chosen by typing / in the chat bar.